Someone who has just inherited a brewery's fermentation-logging scripts wants the smallest possible proof that Claude can ask for a look around the project folder. The bash tool on the Claude API does that with one entry in `tools`. In the Python SDK, the minimal request is:

```python
import anthropic

client = anthropic.Anthropic()

response = client.messages.create(
    model="claude-opus-5-6",
    max_tokens=1024,
    tools=[{"type": "bash_20250124", "name": "bash"}],
    messages=[
        {"role": "user", "content": "List all Python files in the current directory."}
    ],
)

print(response)
```

The code creates a client, picks `claude-opus-5-6`, sets `max_tokens` to 1024, declares the bash tool by type and name, and sends one user message. Running it doesn't list any files yet. The bash tool is a client tool, so the printed response contains a `tool_use` block with the command that Claude wants. The new maintainer's program must then run that command in its own bash session and return the output as a `tool_result`.